**I followed the Opus pattern and set `VERTEX_REGION_CLAUDE_4_5_HAIKU` for Haiku 4.5 in Claude Code. Is that the right name?**

No, the correct name is `VERTEX_REGION_CLAUDE_HAIKU_4_5`. On Google Cloud's Agent Platform, Claude Code's region overrides for the Fable models and the newer Haiku models place the family ahead of the version:

- Claude Fable 5: `VERTEX_REGION_CLAUDE_FABLE_5`
- Claude Fable 5.1: `VERTEX_REGION_CLAUDE_FABLE_5_1`
- Claude Fable 5.2: `VERTEX_REGION_CLAUDE_FABLE_5_2` (added in v2.1.321)
- Claude Haiku 4.5: `VERTEX_REGION_CLAUDE_HAIKU_4_5`
- Claude Haiku 5.5: `VERTEX_REGION_CLAUDE_HAIKU_5_5` (added in v2.1.293)

Claude 3.5 Haiku is the odd one out among Haiku models. Its variable puts the version first: `VERTEX_REGION_CLAUDE_3_5_HAIKU`.